`$POSTGRES_DB` supplies the database name, and `$POSTGRES_USER` the user, in the Docker Compose commands that test a self-hosted Claude Managed Agents backup. Neither is a placeholder. The `postgres` container sets both, so you leave them exactly as written and do not type your own values over them. The command that deletes the test database shows the two variables in use:

```bash
docker compose exec -T postgres sh -c 'psql -U "$POSTGRES_USER" -d postgres -c "DROP DATABASE ${POSTGRES_DB}_restored"'
```